Elena, a frontend developer, watches Claude finish a bug fix and reaches for **Create PR** in claude.ai/code. The button is inactive. This didn't happen before her company moved its Claude Code cloud sessions to a self-hosted environment (public beta, Team and Enterprise plans).

The difference is a `Stop` hook, the Claude Code hook that runs when Claude finishes responding. Anthropic-hosted sessions run one that prompts Claude to commit and push its work. The self-hosted runner, the process executing sessions on her company's machines, doesn't install it. Without the hook, a session that ends with uncommitted changes leaves them only on the runner's disk, and **Create PR** stays inactive until the branch exists on the remote. Her platform engineer can add a `Stop` hook in `~/.claude/settings.json` on the runner host.